A refused Claude response may contain a tool call with no result, or text that ends in whitespace, and neither belongs in the message that a fallback model continues. This Python SDK fragment filters out `tool_use` blocks, then strips the end of the last block when the list is non-empty and that block is `text`:

```python
blocks = [block for block in content if block.type != "tool_use"]
if blocks and blocks[-1].type == "text":
    blocks[-1] = blocks[-1].model_copy(update={"text": blocks[-1].text.rstrip()})
```

The cleaned `blocks` become the assistant turn in a fallback credit retry, a Messages API beta enabled by `fallback-credit-2026-07-01`.